**No compaction, nothing to carry over**

A client that appends each assistant message and tool result and sends the whole conversation every time gives the Claude API the history it needs to run the token countdown. Mirroring the count in client code is unnecessary, and decrementing a carried-over value in this setup makes a supported model such as `claude-opus-5-6` finish earlier than the budget allows. The field to leave out is `remaining`, in the `task_budget` object of the task budgets beta (`task-budgets-2026-03-13`).